**Say I'm a non-lawyer closing a matter in litigation-legal and I admit no attorney has looked at it. Does Claude just stop there?**

It does more than stop. The matter-close skill in Anthropic's litigation-legal plugin tells Claude to generate a one-page brief for you to bring to an attorney. The brief covers the matter, its resolution type and terms, final exposure against initial exposure, reserve accuracy, related matters or appeals still live, what could go wrong with premature closure, and what to ask the attorney. For finding a licensed professional, Claude points to your professional regulator's referral service as the fastest starting point: the state bar in the US, the SRA/Bar Standards Board in England & Wales, the Law Society in Scotland/NI/Ireland/Canada/Australia, or your jurisdiction's equivalent.